**Q: My sales order export has minus signs on the quantities. How does data-consolidate in Claude for Manufacturing treat them, and what if only some lines are negative?**

It depends on whether the signs are consistent. On `sales_orders` and fulfilment rows, the Claude for Manufacturing data-consolidate skill raises `sign_convention` when every line of that record type from that source is negative. In that case `qty` holds the absolute value, the original signed value stays in `qty_verbatim`, and the rule is stated once per source in the figures block. A demand total is never negative.

If some lines of the record type are negative and others are positive, `mixed_sign` fires instead. The skill then changes no sign and computes no total for that record type until the plant says what the signs mean.